**Q: What powers the newer Claude Duet features?**

According to Anthropic, the latest capabilities added to Claude Duet since its research preview are powered by the company's best models for knowledge work. Claude Duet is Anthropic's app for busy professionals, where Claude acts as a proactive agent and comes to the user first. The claim appears in the announcement for the webinar "Meet Claude Duet: Your Proactive Agent for Work," scheduled for Dec 17, 2026, which uses the wording "powered by our best models for knowledge work." That announcement does not name a particular model version.